Filling in a provisioning ticket, an engineer at a glass manufacturer has to describe the machine that will connect claude.ai to the furnace-log MCP server.

That machine runs the tunnel stack of a Claude Enterprise MCP tunnel under Docker Compose. The ticket needs these entries:

- **System:** a Linux host or VM
- **Docker Compose:** 2.24 or later
- **cosign:** 3 or later, used to check the release's signatures and provenance
- **OpenSSL:** 3
- **Account:** a user with access to Docker and `sudo`
- **Firewall:** DNS allowed, plus outbound connections on TCP 443 to the required hostnames

The engineer runs the setup commands in bash or zsh, while an Owner or Primary Owner handles the steps in claude.ai. If the infrastructure team offers Kubernetes in place of a host, this route no longer applies, and the tunnel is set up with Helm.